A multiplayer game studio runs a chat-moderation service whose identity tokens list several intended recipients. One of them begins with the value configured for Claude access but has extra characters after it. The developer assumes that this is close enough, and the login keeps failing.

Workload Identity Federation on Claude Platform doesn't accept a near match here. A federation rule, which sets the conditions that an incoming JWT must meet, has an `audience` value, and the JWT's `aud` claim must contain that value exactly. Multiple recipients are fine: when `aud` is an array, a single element has to match the rule's `audience` exactly.

Decode the token to see what `aud` holds:

```bash
jq -rR 'split(".")[1] | gsub("-";"+") | gsub("_";"/") | @base64d | fromjson' <<< "$JWT"
```

Then correct either the rule's `audience` or the audience that the identity provider issues.